**How risk is limited when Claude operates your Mac**

Letting Claude control real apps from the Claude Code CLI carries risk, and several protections lower it with no setup. An app stays off limits until you allow it in that session, which is per-app approval. Before you allow one with shell, filesystem, or system settings reach, a sentinel warning flags it. Screenshots omit the terminal. Pressing `Esc` there halts Claude, and a lock file keeps a second session from controlling the machine simultaneously. Together these are the built-in guardrails of computer use, available on Pro, Max, and Ultra plans and in public beta for Team and Enterprise.